**False edits and failed diffs on a Claude Code runner**

Diffs that fail or report edits nobody made can result when most of a clone's filters are skipped (plain Git LFS is not skipped). A partial clone might also require fetching in full. A symlinked entry for `.git/objects` or `.git/index` causes an outright failure, while `git ls-remote`, commands behind a prefix such as `timeout`, and Windows all lead to a question first. These are breaking changes in Claude Code 2.1.348 to the self-hosted runner's git reads without workspace trust.